**New here. I registered an OAuth app so developers can sign in to our self-hosted Claude Managed Agents server from the terminal. Where does its client ID go, and can I request more scopes?**

Put it in the `login_client_id` field of that provider's entry under `auth.issuers` in the settings file. Terminal login uses the application with that client ID. If you list several issuers, only one of them may set the field.

Scopes go in `login_scopes`, which defaults to `[openid]` and needs `login_client_id`.

```yaml
login_client_id: my-terminal-app
login_scopes: [openid, profile]
```

The extra scope here is an example, so use the ones your provider defines. The entry still needs `name`, `issuer_url`, `audiences`, and `roles`, `default_role`, or both.